A long request stops at about the 30-minute mark and leaves no resumption token, even though the Resumable Messages beta is enabled and the default server timeout of 60 minutes hasn't passed. This outcome is possible on Claude Models on Google Cloud (Anthropic managed), where requests can end once 30 minutes have elapsed. The missing token is the value that a follow-up request would have sent to resume the turn, and the server timeout is the limit on how long the API works on a single request.